Mariana builds training simulations in Unity and wants trainees to enter a live video room from inside the app. She needs a starting shape for the C# method that does the joining. The Zoom plugin, kept at partner-built/zoom-plugin in the anthropics/knowledge-work-plugins GitHub repository, has one in its video-sdk skill. The example is titled Unity Session Join Pattern, and it shows one asynchronous method for joining a Zoom Video SDK session from Unity. The method takes a session name and a user name, and it is `async` because it awaits a token before anything else happens.

```csharp
public async Task JoinVideoSession(string sessionName, string userName)
{
    var token = await tokenClient.FetchVideoToken(sessionName, userName);

    zoomSdk.Initialize(initParams);
    zoomSdk.OnSessionJoin += HandleSessionJoin;

    zoomSdk.JoinSession(sessionName, userName, token);

    zoomSdk.GetAudioHelper().StartAudio();
    zoomSdk.GetVideoHelper().StartVideo();
}
```

Mariana can use `public async Task JoinVideoSession(string sessionName, string userName)` as her signature.